A sign maker has three possible openers for a restaurant owner: the restaurant just opened a second location, they share a customer, and she did good work for a similar place. She asks which should lead. The outreach-composer skill in Anthropic's Small Business plugin defines a personalized email as one that could only have been sent to that person, not a template with the company name merged in. It ranks hooks, the specific reasons for writing, from strongest to weakest:

1. A buying signal from `lead-finder`, such as a permit filed, a location opened or a role posted
2. A shared connection or customer
3. Something specific about the prospect's business the owner can genuinely speak to
4. A relevant result the owner produced for a similar customer

By that order, the newly opened location is her strongest hook.